`/resume` and `/export` are two Claude Code slash commands for handling conversations. `/resume`, added in version 1.0.27, switches between conversations from within Claude Code. `/export`, added in version 1.0.44, quickly exports a conversation for sharing. Claude Code is Anthropic's agentic coding tool that runs in the terminal and takes natural language commands.